**Q: Porting an agent from the Messages API to Claude Managed Agents. My advisor tool has a token cap, a use cap and caching configured. Do those three carry over?**

None of them do. `max_uses`, `max_tokens` and caching options are accepted by the Messages API's advisor tool (type `advisor_20260301`), the beta feature that lets your model consult a stronger model mid-generation. Claude Managed Agents configures the advisor, also in beta, through a setting in the agent's `multiagent` block:

```
"advisor": {"type": "enabled", "model": ...}
```

This setting takes no `max_uses`, `max_tokens` or `caching` options, so drop them when you port. If your design depends on those controls, the Messages API advisor tool is the version that offers them.